**Q: When a Claude Code subagent writes so much that it hits the output token limit, I only get the tail of its answer, right? That has bitten me before.**

That was the earlier behavior, and it changed in Claude Code 2.1.325 (November 13, 2026). Before that release, a subagent (an agent that Claude hands part of a task to) that was cut off at the output token limit returned only the end of its answer. From 2.1.325, the cut-off subagent began being asked for the whole answer again, more briefly. The result you should expect is a shorter version of the complete answer in place of a closing fragment. If you still receive only the ending, check your installed version with `claude --version`.